Owen, a network administrator at a university lab, wrote iptables rules that redirect all outbound connections from a Claude Code container to a proxy. He wonders whether the ordinary proxy he already runs can receive them.

What arrives after a redirect is a raw TCP connection, and that calls for a transparent proxy. A regular proxy expects the client to connect to it on purpose and speak HTTP CONNECT or SOCKS. A transparent proxy intercepts traffic at the network level instead, can handle raw redirected TCP connections, and needs no configuration on the client. Squid or mitmproxy in transparent mode are examples.

This makes a transparent proxy useful in Claude Code and Agent SDK deployments where some tools ignore `HTTP_PROXY` and `HTTPS_PROXY`. Modifying HTTPS requests still takes TLS termination and a CA certificate that the agent trusts, so Owen has to set those up as well.